An integration test at a dairy cooperative downloads a company plugin's zip, then waits for a matching entry in the organization's activity log. The wait times out on every run, although the file arrives.

The test's assumption is wrong. The Compliance API Activity Feed is not a complete list of archive downloads made through the Plugins API, which Claude Enterprise organizations use to manage plugins. When the plugin is organization-owned, the feed never records a download of its archive, so this test cannot pass. Switching to a member-owned plugin does not make it dependable: the feed can record such a download as `claude_plugin_archive_accessed`, but `GET /v1/organizations/plugins/{plugin_id}/versions/{version}/content` returns the files even if the feed records nothing.

The test should check the downloaded zip itself. If the cooperative wants a full count of its tool's downloads, the tool has to log them.